**Q: Scoped API key renamed or its activation switched. Logged? With old and new values?**

Both changes are logged under one Compliance API activity type, `scoped_api_key_updated`, which `GET /v1/compliance/activities` returns. It covers a rename or a change in activation state, and `api_key_id` gives the key's tagged ID.

Details sit in the optional `updates` array. Every entry has a `type` saying which field changed (`"activation_state"`, `"name"` or `"unspecified"`), plus `previous_value` and `current_value` as strings. An entry for a rename could look like this:

```json
{
  "type": "name",
  "previous_value": "reporting-key",
  "current_value": "reporting-key-v2"
}
```

Since `updates` is optional, handle records that arrive without it.